Meera runs a household in Pune and keeps track of five separate accounts: power, water, the piped gas line, her husband's postpaid phone and the home internet. She would like to ask about them in one place while she is already chatting with Claude.

The Claude marketplace lists a plugin for that job. It is called MyBills AI, although the title on its listing is spelled "MyBiils AI". The plugin checks household bills in India right inside the chat, and it covers five kinds: electricity, water, piped gas, mobile postpaid and broadband. Each of Meera's accounts falls into one of those categories. She can add the plugin with the "Add to Claude" button on its listing and then check her bills in the conversation.